To learn which combinations of configuration options switch off a security check, an auditor first needs to know where each check runs in the code and what it protects. That list covers audit logging, resource and rate limits, input validation and strictness modes, sandboxes and privilege dropping, cryptographic parameter selection, transport security and certificate verification, authorization, and authentication. Every entry names the locations where the check actually executes, called enforcement points, along with the handlers or resources behind them. Claude builds it in step 2 of the configuration interaction audit, the third stage of the Claude Security plugin's attack-surface-analysis skill for Claude Code.